**Fine-grained tool calling: handling invalid JSON in Python**

Fine-grained tool calling in the Claude API disables the API's validation of streamed tool arguments, so Claude might generate invalid JSON that reaches the application, such as `"word_count": undefined` in place of a proper number. Parsing should be guarded so that such output is handled gracefully. The example parses `chunk.snapshot`, the cumulative JSON received so far:

```python
try:
    parsed_args = json.loads(chunk.snapshot)
except json.JSONDecodeError:
    print("Received invalid JSON, continuing...")
```